The issue-summarizer agent is a component of the Sentry plugin for Claude Code, a debugging plugin listed in the Claude plugin marketplace on claude.com. Its job is parallel analysis of multiple Sentry issues. The plugin's listing counts it among the key features, alongside automatic pattern detection across error types and root cause investigation.